**The breakout component library**

The component library of the breakouts in Anthropic's Agent SDK workshop (`anthropics/agent-sdk-workshop`) supplies the pre-built parts from which participants assemble agents. It has two kinds of parts, six of each:

- Tool categories: `schedule`, `knowledge`, `support`, `ops`, `code`, `memory`
- Sub-agents: `researcher`, `summarizer`, `classifier`, `verifier`, `writer`, `procedure_runner`

Component picks go in the breakout's `config.py`, next to the system prompt.